**Could Claude read local files just by browsing?** *Uploads are off and the container has tight network rules, so I figured the disk was safe.*

It could, through a `file:` URL. When your driver for the SDK browser toolset (beta, Python and TypeScript) opens one, Claude can read files on the machine that hosts the browser. Egress rules, the container's limits on outbound traffic, offer no protection against this.

Schemes pass through the SDK unexamined, so the driver, meaning your class that operates the browser, has to turn them away. Reject `file:` along with anything else you never meant to support, for example `view-source:`, `data:` and `javascript:`. An allowlist of `http` and `https` covers what most drivers need.